**Tidying a static site's repository**

Lena maintains a documentation site for an open-source library. She wants an agent that runs the build, reads the errors and fixes broken links in the files, and she has started sketching two tool definitions of her own called "run" and "patch".

Claude Platform already has a tool for each job: the Bash tool and the Text Editor tool. Both have a schema and a reference implementation, so Lena can start from those and drop her sketches.

They differ in what else she needs to study. The Text Editor tool has a set of commands, which she should learn for the link fixes. The Bash tool carries security considerations, and she should read them before letting the agent run anything on her build machine. Each tool has its own page on platform.claude.com with its schema and reference implementation.